A strategy director at a hotel group has been asked whether the company is prepared to adopt AI, and he isn't sure which parts of the business to examine. The organizational readiness assessment matrix in Anthropic's Enterprise AI Transformation Guide supplies a list. It scores an organization on eight dimensions:

1. Executive commitment
2. Data infrastructure
3. Technical capabilities
4. Change management
5. Cross-functional collaboration
6. AI/ML maturity
7. Risk and compliance
8. Budget and resources

The list covers leadership, people and funding as well as technology, so his review can't stop at the IT department. He gives each dimension its own score and adds the eight together. The guide intends this assessment to happen before an organization's first few pilots, to determine its optimal transformation path.